# Worked Example: Two Failures on the Way to a Host Start

Consider a developer embedding Zoom meetings in a web app with the Zoom Meeting SDK, with a flow in which the host starts the meeting. She works from the Meeting SDK Web preflight runbook of the partner-built Zoom plugin for Claude.

Her design calls for a custom interface, but the runbook advises taking the default/full UI first and switching to a custom UI after join/start has become stable. She postpones the custom work.

Next she takes inventory against the runbook's required credentials. She has the Meeting SDK app's Client ID and Secret, a Meeting SDK signature/JWT that her backend generates, and the meeting identifiers `meetingNumber` and password. The list also includes a ZAK, a credential for host start flows when needed.

**Failure one: a 401.** Her first attempt returns a 401 error. The runbook's decision tree groups 401 and signature errors together and offers three suspects: the claims in the backend signature, time skew, and mismatched app credentials. She checks each one and finds that her backend is using the credentials of a different app. Correcting the mismatch clears the error.

**Failure two: a screen with no meeting.** Now the UI loads, yet she cannot get into the meeting. For that symptom the tree points to a wrong role, ZAK or password field, or to invalid meeting data. Her `meetingNumber`, password and role check out, and the ZAK turns out to be wrong. After she fixes it, the host start completes.

With join/start stable on the default UI, she begins the custom interface.